Three medical faculties and one pharma company, every one of them based in Istanbul, were due to begin pilots of a hackathon project within weeks, Anthropic reported on June 15, 2026. The pilots were still upcoming at that date. The project was Medkit, Bedirhan Keskin's tool for practicing on simulated patients, which had taken first place in the Built with Opus 4.7 hackathon.